**Showing the agent's text in a Ruby Managed Agents program**

To put what a Claude Managed Agents agent says on the terminal, a Ruby program picks the text-bearing events out of the session's event stream (a beta API in the Ruby SDK) and walks through their content blocks, printing `block.text` for each one. The events to pick are those whose type is the Symbol `:"agent.message"`.

```ruby
# stream comes from client.beta.sessions.events.stream_events(session.id)
stream.each do |event|
  next unless event.type == :"agent.message"
  event.content.each { |block| print block.text }
end
```